**Context-management patterns**

Context-management patterns on the Claude Platform keep a long-running agent inside the context window, which is the bound on what Claude can see. They also keep the agent affordable as the turns add up. The Claude Platform 101 course teaches four such patterns, in the part of the course that extends an agent beyond the developer's own code.